While building a client that repeatedly checks on a long-running agent job over the Model Context Protocol (MCP), Dmitri decides that the way messages are encoded and sessions are handled should change. Since an agent is involved, he drafts his proposal for the MCP Agents Interest Group.

The right owner is the Transports WG (Working Group). Transport wire formats and session mechanics belong to that group and are out of scope for the Agents Interest Group. The two are still connected: the Agents charter lists the Transports WG as a related group because task polling, multi-round-trip requests, stateless operation, and request association all depend on transport and message-flow semantics. Dmitri should take the encoding and session changes to the Transports WG. His agent scenario remains relevant to the Agents Interest Group, which coordinates with other groups when agent use cases raise transport questions.